**I use several git worktrees and assumed each one builds up separate memories in Claude Code. Where are the files, and are they really separate?**

They are shared, not separate. Claude Code stores local auto memory, the notes Claude writes for itself, at:

```text
~/.claude/projects/<project>/memory/
```

The `<project>` part is derived from the git repository, so all worktrees and subdirectories within the same repo use one auto memory directory. Launching from a second worktree or from a nested folder leads to the same notes. Outside a git repo, the project root is used instead. This is the default location, and the `autoMemoryDirectory` setting in `settings.json` can move it elsewhere.